A web developer opens many short Claude Code cloud sessions. His configuration includes a slow-starting MCP server of the stdio type that he rarely needs, and the first reply of every new conversation was held up until it was ready. He considered deleting the server from his configuration.

He can keep it. Claude Code 2.1.288, released on October 2, 2026, improved cloud sessions so that a new conversation's first turn no longer waited for a stdio MCP server whose config sets `alwaysLoad: false`.

The setting he needs in that server's config is:

```
alwaysLoad: false
```

The improvement has specific conditions: it concerns cloud sessions, the first turn of a new conversation, and stdio MCP servers whose config sets `alwaysLoad` to false. With those met, his first message proceeds without waiting for the slow server.